**Configuring browser tools one at a time**

Each tool in `browser_toolset_20260801`, a browser toolset version in the Claude Messages API, can be configured individually. To find the right key, look at the `name` on that tool's `tool_use` blocks: the member whose blocks read `name: "type"` is configured under `type`. There is one such field per member tool, and all of them are optional. The object that collects these fields is `BrowserToolsetConfigs`.